The number 12700 recurs in PowerPoint line and border XML, as in `<a:ln w="12700">`, because 12700 EMUs make exactly 1 point. EMUs are the units in which PowerPoint OOXML records sizes and positions. For measurements given in pixels, the factor is 9525 EMUs per pixel, on the condition that the resolution is 96 DPI. These two conversions are recorded in the PowerPoint XML reference that ships with the pitch-deck skill of the Pitch Agent plugin, in Anthropic's anthropics/financial-services repository on GitHub.